A support manager's team already syncs its instructions for Claude from GitHub, and now the workspace admin wants Claude to be able to submit edits to those files rather than only use them.

In Claude Tag, the admin grants Claude write access by adding the skills repository to a bundle, a collection of repositories and plugins under Claude's access. The Claude GitHub App must already be linked to the GitHub organization. Then:

1. Go to `claude.ai/admin-settings/claude-tag`.
2. Under **Claude's access**, open a bundle on the **Bundles** tab.
3. In the bundle's **What's in it** section, select **Add**, then **Repository**, and pick the repository.

The repository then shows in the **What's in it** table with **Repository** as its type.